Staff at a public library ask a chat tool things like "How many audiobooks went out in March, by branch?" The first version glues the whole circulation export into the message alongside each question.

Questions of this kind require computing over a table: sums, filtered counts, group-bys and date filters. On Claude Platform, the file should be uploaded with the Files API, and Claude should query it with code execution, so the rows stay out of the prompt.

Pasting is costly because the table counts as input each time it is sent. In Anthropic's test, a public CSV of 1,862 rows came to about 91,000 input tokens on every request when pasted. Claude Sonnet 5 also answered only 7 of 25 aggregate questions correctly that way, compared with all 25 when it queried the uploaded file. Neither approach used prompt caching.